**Retiring a stored secret an agent no longer needs**

Priya builds an internal research agent for a logistics firm. The team recently stopped using one of its outside services, and the login she had stored for the agent is still sitting there. She wants it gone.

The Claude API has a beta endpoint for this, Delete a Credential. It removes one credential from the vault that contains it. The HTTP method is `DELETE` and the route is:

```
DELETE /v1/vaults/{vault_id}/credentials/{credential_id}
```

Priya fills in the ID of the vault and the ID of the credential, then sends the request. Because the route names a single credential inside a single vault, the call targets exactly that entry. A successful call returns a confirmation object for the deleted credential.